An on-call alert at a payroll-software company is meant to fire when the organization's own encryption key stops working. It scans exported Claude Code transcripts for messages that report a revoked key, and it has never fired.

It cannot fire as written. When a customer-managed key is unusable, for example after revocation, the Compliance API local session messages endpoint (Claude Enterprise only) answers 503 Service Unavailable. It does not return `content_unavailable` messages, the empty records whose `provenance.reason` explains missing content. The reason `cmek_key_revoked` is reserved for this case but is not currently returned.

Base the alert on the HTTP status, and treat it as a prompt to check the key, since a 503 can have other causes. Leave the `cmek_key_revoked` branch in the exporter too, because handling it keeps the client forward compatible.